**Saved text outlives the session that saved it**

What one session writes to a memory store in Claude Managed Agents (beta), later sessions read as trusted memory. That creates a path from a webpage, an email or an upload into future work, if the agent reading that outside text can also save to the store. Write access is on unless you change it, since a store attaches as `read_write` by default. Unless the agent must write, close the path by attaching the store as `read_only`.